"Remove from profile" takes an artifact off your Claude profile. You find it in the artifact's three-dot menu on the profile page. This action doesn't disable the artifact's link, which keeps working unless you make the artifact private. Copies that other people made may also remain. Claude profiles are in beta on Ultra plans, and removing artifacts stays possible after a move to Pro or Max.